Showing Claude a message when a regex matches takes one markdown file in the hookify plugin. The message goes in the body, below YAML frontmatter that holds the rule's `name`, `enabled: true`, an `event` (`bash`, `file`, `stop`, `prompt` or `all`), the regex `pattern`, and an `action` of `warn` or `block`. This layout is the simple rule file format of the `/hookify` command, and a filled-in rule could begin like this:

```markdown
---
name: block-dangerous-rm
enabled: true
event: bash
pattern: rm\s+-rf
action: block
---
```